Binder Gauntlet, the miniprotein binder-design skill in anthropics/life-sciences, gives three pieces of advice for a GPU that runs out of memory or a run in which everything slows down. First, add the GPU's memory to `TOOLS.md`, the file that tells Claude how to call each tool. Second, run one tool per run and batch inside that run. Third, on small cards, drop the largest structure predictor from the in-session screen and use it only for the held-out check. The likely causes are several tools loaded at once or batch sizes suited to a larger card.